**Listing a Plugin's versions in the Claude API: which endpoint, and does the oldest come first?**

The endpoint is List Plugin Versions, part of the Claude API's organization endpoints, and the order is the reverse of what you guessed. Versions come back newest first.

```
GET /v1/organizations/plugins/{plugin_id}/versions
```

Put the Plugin's ID in place of `{plugin_id}`. The most recent version sits at the start of the list and older ones follow it. Keep in mind that the newest version is not necessarily the one the organization's members are being served, because a newly created version does not become the served version when the Plugin's served version has been pinned.